**Sorry if this is basic. I have a project ID and want its chats from the Compliance API, but I have no idea which users are involved. Where do I start?**

Begin with the users. The chats endpoint accepts a `project_ids[]` filter only when at least one `user_ids[]` value accompanies it, so a project ID alone isn't enough. Enumerate the user IDs with List organization users, then combine both filters:

```text
GET /v1/compliance/apps/chats?user_ids[]={user_id}&project_ids[]={project_id}
```

Replace `{user_id}` with an ID from the user list and `{project_id}` with your project's ID. This is also the lookup to run before deleting a classic project, because attached chats block that delete with a 409.